`message.Content` holds the content blocks of a Claude API response in the Anthropic Go SDK. Each block can be one of several variants, so reading the text involves ranging over the blocks, calling `block.AsAny()` and asserting the result to `anthropic.TextBlock`. When the assertion succeeds, the `Text` field has the string. Code that also cares about `anthropic.ToolUseBlock` can use a type switch in place of the single assertion.

```go
for _, block := range message.Content {
	if textBlock, ok := block.AsAny().(anthropic.TextBlock); ok {
		fmt.Println(textBlock.Text)
	}
}
```